**Won't Claude figure out that my harness saves context?**

*My agent loop writes context to external files, much like Claude Code. Seems redundant to explain plumbing to the model. Do I need to?*

Consider explaining it. Without that information, Claude might sometimes try to bring its work to a close as the context limit nears. This applies to harnesses that save context to external files and to those that compact it.

Anthropic's sample prompt tells Claude that its window will be compacted automatically, so it shouldn't stop tasks early over token budget concerns. It asks Claude to save progress and state to memory before the window refreshes, and it closes with:

```text
Never artificially stop any task early regardless of the
context remaining.
```

Adjust the description to match what your harness really does.